A marketer named Yuki is writing the homepage for a directory site that pulls its Model Context Protocol (MCP) server listings from registry.modelcontextprotocol.io. Her draft headline calls the arrangement a partnership.

The Branding clause of the Official MCP Registry Terms of Service rules that headline out. The term "Official MCP Registry" may appear only where it clearly refers to the Registry itself and implies no affiliation, endorsement or sponsorship.

Yuki may write "This data comes from the Official MCP Registry," or say that her company keeps its data up to date by automatically pulling from it. She may not write any of these:

- "This is the website for the Official MCP Registry"
- "We're the premier destination to view Official MCP Registry data"
- "We've partnered with the Official MCP Registry to provide this data"